Direct traffic to a model and advisor calls to that same model compete for one per-model rate-limit bucket on the Claude API. Suppose `claude-opus-5-6` is both called directly and configured as the advisor in the beta advisor tool for a `claude-sonnet-5` executor. A rate limit on the executor ends the entire request with HTTP 429. A rate limit on the advisor leaves the request standing, and the tool result carries the code `too_many_requests`.